It is late, and a first-year analyst has been asked to add a single slide about a company to tomorrow's pitch book. The slide has to summarize the business at a glance and match the look of the firm's template.

The Investment Banking Plugin in Anthropic's `anthropics/financial-services` repository has a command for this. `/one-pager [company]` creates a one-page strip profile, which is a company profile made for pitch books:

```
/one-pager Target
```

He swaps `Target` for the company's name. The command generates a single-slide company profile using a PPT template. The slide is divided into four quadrants: Overview, Business, Financials and Ownership. It respects the template's margins and branding, which is the point he cared about most. He still checks the figures himself, since the repository makes users responsible for verifying outputs.